**Q: We're on Anthropic C# SDK 12.30.0. Do we get `system.message` events when streaming, and is the agent memory beta header in there?**

Neither one is in 12.30.0, since both were added afterward. Client support for `system.message` streaming events came in version 12.31.0 (2026-06-24). The `agent-memory-2026-07-22` beta header was added in version 12.35.0 (2026-07-02). Upgrading to 12.35.0 or later gives you both.

The date inside the header name can mislead you when hunting for the right version. Although the value ends in `2026-07-22`, the C# SDK added it on 2026-07-02, well before the 12.37.0 release dated 2026-07-22.